**Can a Claude Managed Agents agent use one of Anthropic's skills and a skill I made myself at the same time? How do I tell them apart in the request?**

Both kinds go in the agent's `skills` array, and the `type` value on each entry marks which is which. An Anthropic skill uses `"type": "anthropic"` with a `skill_id` such as `xlsx`. Your own skill uses `"type": "custom"` with its ID, and the example below also names a version:

```json
{
  "skills": [
    { "type": "anthropic", "skill_id": "xlsx" },
    { "type": "custom", "skill_id": "skill_abc123", "version": "1" }
  ]
}
```

Note that `version` is written as a string here. `skills` is a top-level field of the CreateAgent body in the Managed Agents beta, and it holds up to 500 entries.